Marketers who set strategy and vision while AI agents proactively carry it out, recommend optimizations and keep making improvements: that is a forecast, not yet the current arrangement at the company that made it. At present, a marketer assigns a job and the platform executes it. The forecast came from Anish Chadalavada, co-founder of Gradial, an AI-native platform for enterprise marketing operations that uses Claude. Quoted in Anthropic's case study on Gradial, he summed up the shift as a move "toward more intelligent execution."